An escape-room hint system runs for an hour per team. Claude should gain new puzzle controls as players unlock rooms and lose the old ones, and the ever-growing transcript needs shrinking now and then. The backend is Go.

Both needs are covered by the Anthropic Go SDK's tool runner (`BetaToolRunner`, itself beta), and each depends on its own entry in `Betas`:

| Goal | Runner method | Entry in `Betas` |
|---|---|---|
| Change the tools mid-run | `AddTools(tool)` / `RemoveTools(tool)` | `anthropic.AnthropicBetaInlineTools2026_09_15` |
| Replace the history with a summary | `CompactBeforeNextTurn(anthropic.BetaCompactionConfigUnionParam{})` | `anthropic.AnthropicBetaCompact2026_09_04` |

Since the hint system does both, it lists both constants. The names are easy to mix up: the inline-tools one ends in `2026_09_15`, and the compaction one ends in `2026_09_04`.